A health reporter searches for enforcement actions against a company and gets nothing back. Before writing that the company has a clean record, he wonders whether an empty result really means no records exist.

If he ran the search through the Arca Life Sciences plugin for Claude (listed as Arca FDA, Trials & PubMed), it does not prove that. The plugin is a read-only search of the records Arca mirrors, meaning the copies Arca holds, and its listing says plainly that this is not complete coverage of every database. Filters also vary by source, so a way of narrowing results that works for one dataset may not exist for another. Where metadata is missing, the plugin reports that it is missing. The reporter should treat an empty result as a lead to check further, not as confirmation.